Someone asks a note-taking app on their phone for a long meeting recap, then picks up a laptop. The phone was showing words as they formed. The laptop shows a blank space and later the whole recap at once.

Each device holds its own stream connection to a Claude Managed Agents session, and live-preview deltas (`event_delta` events of incremental text) are not replayed. They go only to a connection that opted in with `event_deltas[]`, and only while it is open. A connection opened after a model request started receives no deltas for that in-flight event, even if it opted in. The rule is the same on the session-level stream (`GET /v1/sessions/{id}/events/stream`) and on each thread stream (`GET /v1/sessions/{sid}/threads/{tid}/stream`).

The laptop can show a waiting indicator until the buffered `agent.message` delivers the full recap. Incremental text needs a connection opened before the model request begins.